What to build and how to judge it travel in separate fields when a Claude Managed Agents session is given a graded deliverable. The task goes in `description`, the criteria string is wrapped as a text `rubric`, and an iteration limit can optionally go in `max_iterations`. Together they form a `user.define_outcome` event, sent here with the Python SDK to an existing `session`:

```python
STARTER_RUBRIC = "- Every claim cites a source URL"

client.beta.sessions.events.send(
    session_id=session.id,
    events=[
        {
            "type": "user.define_outcome",
            "description": "Write a competitor-pricing report as report.md",
            "rubric": {"type": "text", "content": STARTER_RUBRIC},
            "max_iterations": 5,
        }
    ],
)
```